To look up a single configured cap on metered spend when its ID is already known, a client of the Claude API sends a GET request to `/v1/organizations/spend_limits/` followed by that ID. Written in full, the route is `GET /v1/organizations/spend_limits/{spend_limit_id}`. This operation is called Get Spend Limit, and it belongs to the beta group of organization endpoints. Each call fetches the one spend limit that the ID names.